Gideon, an engineering manager, watched a teammate's Claude Code session launch a very large multi-agent run with no warning and no approval question. He wonders whether a safeguard has broken.

The teammate had ultracode on, the setting that makes Claude plan dynamic workflows automatically. Enabling it counts as opting in to large runs, so three checks are lifted while it stays on. First, the `Large workflow` warning isn't shown for a workflow run. Second, the session's concurrent subagent limit isn't enforced for subagents that Claude spawns with the Agent tool. Third, in auto permission mode, Claude Code doesn't ask for approval of the first workflow launch.

Anyone on his team who wants those checks back in a session can run `/effort ultracode off`.